**The read-only GitHub token in the daily-brief quickstart**

The read-only GitHub token is the control on GitHub in daily-brief, a Claude Managed Agents quickstart in anthropics/claude-quickstarts. The project's security notes begin from the premise that the agent reads text other people wrote and that any of it can try to steer the agent. Every GitHub tool runs without approval, yet because the token cannot write, an instruction planted in that text cannot write to a repository.